When the ID of a plugin marketplace is already known and the goal is to fetch that one marketplace, the Claude API takes the ID as part of the URL path. The caller fills in the `marketplace_id` placeholder and sends a GET request:

```
GET /v1/organizations/plugin_marketplaces/{marketplace_id}
```

The name of this lookup-by-ID operation is Get Plugin Marketplace.